**Does a thread's compaction summary include the request that tripped the trigger?**

*Q: The API stores nothing from the request that pushes a Claude message thread over the threshold. Doesn't that mean the summary stops one step short of my latest messages?*

A: The summary includes them. When threshold compaction (edit `compact_20260112` with `pause_after_compaction` set to `true`) fires on a message thread, the summary spans the whole conversation, down to the new messages in the triggering request, `tool_result` blocks among them. The new thread you create from the `compaction` block doesn't need those messages sent again. This assumes a summary was written; a block with `null` content holds none. The feature is beta (`message-threads-2026-08-12`, `compact-2026-01-12`) on the Claude API, Claude Platform on AWS, and Claude in Microsoft Foundry.